**How should we decide which Claude model and effort level to run for a commerce agent?**

Decide by measurement. Anthropic's September 2026 guide to commerce agents treats model size and the effort setting as one tradeoff, intelligence against latency and cost. Begin by fixing your criteria: the quality metrics your business runs on (task completion, answer relevance, grounded accuracy), the eval score you won't go below, and your p50 and p99 latency and cost budgets. Then run what the guide calls a sweep, which means putting your entire eval suite through every model and effort level you would consider. If you have production traffic, weight the results by your real query mix.